Marcus leads a code review group. His Claude Code plugin already contains a specialist reviewer and a body of written team conventions, and he is hunting for the special syntax a command would need to call on them.

According to the examples in the command-development skill (plugin-dev plugin, anthropics/claude-plugins-official), a plugin command reaches these components in ordinary prose. To delegate a complex task to a plugin agent, the command says:

```markdown
Launch the [agent-name] agent for [task description].
```

To draw on a plugin skill for specialized knowledge, it says:

```markdown
Use the [skill-name] skill to ensure [requirements].
```

Marcus fills the brackets with real names. The skill's `complete-review.md` example does this with the line "Launch the code-quality-reviewer agent for detailed analysis." and then asks the coding-standards skill to validate naming conventions, formatting and similar items.